**Q: When prompting Claude for a web page, what rule should I give it for combining fonts? I figured similar-looking fonts go best together.**

The advice in the Claude Cookbook guide "Prompting for frontend aesthetics" (October 21, 2025) runs the other way: high contrast is what makes a pairing interesting. Its typography-only prompt, a block of font guidance added to the system prompt, states the principle in one line:

```text
**Pairing principle:** High contrast = interesting. Display + monospace, serif + geometric sans, variable font across weights.
```

That gives three ways to get contrast. You can set a display font against a monospace font, set a serif against a geometric sans, or use a variable font across its weights. The line sits inside `<use_interesting_fonts>` tags, and the guide's Python notebook passes it to `claude-sonnet-5-5`.